**I thought every scope was enabled by default on a new Claude sign-in app. Is adding `offline_access` to the request enough?**

Not on a freshly created app. An app that you create for signing in with Claude (a beta feature) starts with three scopes turned on: `openid`, `email` and `profile`. The fourth, `offline_access`, takes a manual step. Open the app's **Permissions** tab and turn on **Offline access** first, and only then request the scope, for example:

```
openid email offline_access
```

What `offline_access` gives the app is a refresh token representing the other scopes in the request, here `openid` and `email`.